The anthropic-sdk-typescript `CLAUDE.md` tells contributors to rarely silence a checker. Its reasoning is that a suppression usually means the code is doing something wrong, so the code or its types should be fixed first. A suppression that stays names its rule and has an obvious reason. The same guide puts type safety first: going around the type system is occasionally necessary, but it usually signals that something should be restructured.